Project skills, plugin skills and managed skills are the three scopes for sharing a skill in Claude Code. A skill is a `SKILL.md` file of instructions that Claude adds to its toolkit. You share project skills by committing the `.claude/skills/` directory to version control. You share skills through a plugin by creating a `skills/` directory inside that plugin. Managed skills are deployed across a whole organization through managed settings. The audience you want to reach determines which of the three scopes to use.